# Review: which keys in this Claude Code policy change prompt users?

**Change under review:** an update to server-managed settings, the configuration a Claude for Teams or Enterprise organization delivers to Claude Code from Anthropic's servers. These comments apply to interactive sessions where Claude Code asks for approval, such as those that fetch settings with an API key.

**`sandbox.ripgrep` added.** Expect the security approval dialog. The key points at an executable that Claude Code runs, and `sandbox.bwrapPath` and `sandbox.socatPath` need approval for the same reason.

**`sandbox.network.tlsTerminate` added.** This also prompts. It belongs to the group that lets the sandbox proxy read, reroute, or authenticate traffic, or weakens isolation. The others in that group are:

- `sandbox.network.httpProxyPort`
- `sandbox.network.socksProxyPort`
- `sandbox.network.allowAllUnixSockets`
- `sandbox.network.allowUnixSockets`
- `sandbox.network.allowMachLookup`
- `sandbox.credentials`
- `sandbox.allowAppleEvents`
- `sandbox.allowNestedUserNamespaces`
- `sandbox.allowNewRepositories`
- `sandbox.enableWeakerNestedSandbox`
- `sandbox.enableWeakerNetworkIsolation`
- `sandbox.filesystem.disabled`

**`sandbox.credentials` containing only `deny` rules.** No approval is needed. A block limited to `deny` rules or `"preset": "standard"` restricts the sandbox and hands the proxy no credential.

**`sandbox.network.allowedDomains` edited.** Alone, this allowlist never needs approval. In this payload it sits beside `sandbox.network.tlsTerminate`, which acts on it, so the user's approval covers its entries. Each later addition or removal by an administrator brings the dialog back. An approval for `sandbox.credentials` covers the allowlist in the same way.

**`claudeMd` added.** This key delivers a managed CLAUDE.md, which is instruction text for Claude and not a command Claude Code runs, so it applies without approval on v2.1.260 or later. Earlier versions did require approval. Tools that Claude uses while following the instructions still go through permission checks.